Validating every path, rejecting attempts to leave the configured root directory and keeping an allowlist of processes that may be spawned are duties that fall on the developer of a bundled local MCP server. The reason is that the process has the full privileges of the user, and nothing in the manifest confines it. Anthropic's build-mcpb skill (mcp-server-dev plugin) gives this warning about MCPB and directs readers to its `references/local-security.md` file.